Neither of the values an Anthropic federation issuer starts with suits Azure managed identities. Left at its default, an issuer accepts tokens that live for 1 hour. Created through the **Microsoft Entra** tile in the Claude Console's **Connect workload** wizard, it accepts `7500` seconds. Managed identity workloads need `86400`, because Azure issues their tokens with up to 24 hours between `iat` and `exp`. The trade-off is a longer window in which a leaked Entra token can be exchanged. The setting behind all three numbers is `max_jwt_lifetime_seconds`.